The `triage.md` template of the subpoena-triage skill, in Anthropic's claude-for-legal litigation-legal plugin, begins with identifying fields: slug, date served, entity served, incoming file and classification. Classification takes one of five values: third-party-docs, third-party-depo, party, CID (civil investigative demand) or grand-jury. Twelve headings follow, in order: key fields, categories sought, custodians/systems likely implicated, portfolio cross-check, scope and burden analysis, privilege analysis, objections framework, compliance plan, deadlines, immediate actions, recommendation and citation verification.